**Q: I had assumed Claude Mythos had been in AWS GovCloud for a while already, like some other Claude models. Is that right?**

No. Anthropic's announcement of November 30, 2026 marked the first time that Claude Mythos was available in AWS GovCloud (US). Anthropic describes Mythos as its most advanced cybersecurity model, and the version made available there is Claude Mythos 5.2, offered through Amazon Bedrock. You may be thinking of Claude Opus 5.5 and Claude Sonnet 5.5, which were already generally available in AWS GovCloud (US) at that date. Mythos 5.2 is limited to organizations verified through Anthropic's Cyber Verification Program that also meet additional eligibility requirements.